**`disableLocalConfigCache` (Claude Desktop)**

`disableLocalConfigCache` is a Claude Desktop setting that keeps only the organization ID and the organization's restrictions on disk. It was added in v2.7032.0 (2026-09-22). Unlike the MDM keys of the same release, which are deployed through a plist or the registry or written as JSON configuration, this setting is made in the Claude admin console only.